**Keeping `max` effort means letting the model think**

A developer who wants `max` or `xhigh` effort can't also turn thinking off on a Claude model that limits effort without thinking. The Claude API returns a 400 `invalid_request_error` whether thinking was switched off by `"disabled"` or by `"between_tools"`. The error advises "Use effort 'high' or below, or enable thinking," but the `"enabled"` type is refused by these models too. What works is leaving out `thinking` or choosing adaptive thinking:

```json
{
  "thinking": {"type": "adaptive"},
  "output_config": {"effort": "max"}
}
```